Example sessions at claude.ai/science give people a way to start with Claude Science, Claude's set of research plugins and interactive viewers, without supplying their own data. A user opens one of the examples and sends a message at the end of it, which continues the session in the user's own chat. Running an analysis needs the **Claude Science: Research and analysis** set of plugins.